**Request-body and media error codes in token counting**

The Claude API's beta `POST /v1/messages/count_tokens` endpoint lists these codes under HTTP status 400:

- `request_body_encoding_invalid`
- `request_body_encoding_unsupported`
- `request_json_values_limit_exceeded`
- `document_text_limit_exceeded`
- `media_processing_failed`

A related code, `request_body_too_large_after_decoding`, has a different status, HTTP 413. All six are delivered in the response body as the value of `error.details.error_code`.